**Q: Self-correcting SQL loop in the Claude Cookbook: how many tries, and what comes back if none work?**

Three tries by default, and `None, None` if all of them fail. In the Text to SQL guide (Python, September 23, 2024), `generate_prompt_with_self_improvement(query, max_attempts=3)` has Claude write SQL, executes it, and asks Claude for a fix after an error. It returns `sql, result` at the first successful execution. The `max_attempts` value is meant to be adjusted for the use case and performance requirements. Callers check the first returned value:

```python
final_sql, result = generate_prompt_with_self_improvement(user_query)
if final_sql:
    print(final_sql)
    display(result)
else:
    print("Failed to generate a valid SQL query.")
```

Here `user_query` is the natural-language question, and `display` comes from `IPython.display`.